**`sent_by_user_id` on remote session messages**

`sent_by_user_id` is a string-or-null field on each entry from the Claude Compliance API's Retrieve remote session messages endpoint. It identifies the human account that sent the turn on an agent-owned session. On user-owned sessions the field is often null. A null value there does not mean that the account in the session's `user` metadata sent the turn, so the turn should not be assigned to that user on the strength of the null.